**Does leaving off the read scopes make a Claude Tag key safe to share?**

An admin might strip `read:claude_tag` and `read:plugins` from an Enterprise Admin API key and assume that it can no longer put plugins into a Claude Tag Bundle, the set of tools that Claude gets in attached Slack channels and workspaces. That assumption is wrong. One scope, `write:claude_tag`, authorizes adding a plugin, with nothing else alongside it. Access is therefore managed by restricting who has any key carrying `write:claude_tag`. The Claude Tag API is in beta and is offered to Claude Enterprise organizations only.